# Briefing for reviewers: the sensitivity analysis in a trade-study memo

**Subject.** The trade-study-report skill, part of the Claude for Manufacturing plugin in the GitHub repository anthropics/claude-plugins-official, instructs Claude to test each trade study with a sensitivity analysis. That analysis varies the weights given to the decision criteria and checks whether the ranking of options holds.

**It should always be there.** The skill's instruction reads: "This runs every time. It is never optional". The rule applies regardless of how confident the ranking looks or how much time remains before the review. The skill's reference on the subject is titled "The sensitivity analysis — the most valuable part, and the most skipped."

**Look for the deciding criterion.** Criteria do not matter equally to the outcome. Some can shift over a wide range and leave the winner unchanged, while one often settles everything, and Claude is told to name it. The skill notes that a decision hanging entirely on the cost weighting calls for a different conversation from one hanging on manufacturability. That remains true even if both currently favor the same option.

**Expect an uneventful result to be reported in full.** An analysis may come back "stable across the whole plausible range, no flip found," where a flip means a change of winner. The skill treats this as evidence that makes the recommendation strong, and it places the result in the memo on equal footing with a finding of fragility. For a reviewer, a reported absence of sensitivity is what permits sign-off without re-running the numbers personally.